**I've worked with HTTP streaming for years and I'm curious: what problem was MCP's SEP-1699 trying to solve?**

The problem was connections that servers had to hold open. When SEP-1699 was created on 2025-10-22, the Model Context Protocol (MCP) spec for the Streamable HTTP transport did not allow a server to close a connection while it was still computing a result.

In practice, unless the client disconnected from its side, the server had to maintain the connection, and that connection could be long-running. SEP-1699, titled "Support SSE polling via server-side disconnect", addressed this by letting the server close the connection early once it has sent the client a server-sent event (SSE) carrying an event ID. The proposal is a historical record of the accepted design; the current MCP specification holds the authoritative requirements.